# Exercises: Predict the Cache Outcome in the Claude API

These exercises use two rules of Claude API prompt caching. First, the cache is a prefix match, so a change invalidates everything after it. Second, the key for each breakpoint (a `cache_control` marker) is derived from the exact bytes of the rendered prompt up to that marker.

**Exercise 1.** A prompt has breakpoint A early and breakpoint B later. Between two requests, a single byte changes at a position after A and before B. Which breakpoints are invalidated?

*Answer.* Only B is invalidated. A difference at position N affects all breakpoints at positions >= N, and A sits before N.

**Exercise 2.** A scheduling assistant interpolates the current time into the header of its system prompt. The developer marks the last system block and the latest turn. What can be read from the cache after the header?

*Answer.* Nothing after the timestamp is cacheable, regardless of the markers. Stable content has to physically precede volatile content in the rendered prompt, and here a volatile value stands in front of the instructions and all the messages.

**Exercise 3.** With the timestamp removed, the assistant holds a multi-turn conversation. Before each request it sets this marker:

```json
// Last content block of the last user turn
messages[-1].content[-1].cache_control = {"type": "ephemeral"}
```

What does the next request reuse?

*Answer.* It reuses the entire prior conversation prefix. The breakpoint is on the last content block of the most recently appended turn, and the following request only adds content after that point.